"Gets tides." That is the complete explanation attached to a function in a kayak rental shop's planning app, which is being prototyped with `claude-opus-5-6` on the Claude API. Some calls arrive without the required harbour code, and the developer starts writing logic to guess the missing value.

The guesswork treats the symptom. An invalid tool call from Claude, such as one lacking required parameters, usually means that there wasn't enough information for Claude to use the tool correctly. For that reason, the recommended fix during development is to write more-detailed `description` values in the tool definitions and try the request again. For this app, the text could say what a harbour code looks like and that every call needs one.

If an invalid call still appears, the app can answer it with a `tool_result` block that has `"is_error": true` and explains the problem.